**Matching server names to the plugins that supply them**

An integrations developer sees server names beginning with `plugin:` in Claude Code and keeps a notes file guessing which plugin each belongs to. These are MCP (Model Context Protocol) servers defined by plugins, and their names follow the pattern `plugin:<plugin-name>:<server-name>`.

The JSON plugin list gives him the mapping directly:

```bash
claude plugin list --json
```

When a marketplace-installed plugin defines any MCP servers, its object includes `mcpServers`, an object holding those definitions. Next to it, the string `mcpServerNamespace` gives the `<plugin-name>` part used in each server name. If the namespace is `formatter`, that plugin's servers are named `plugin:formatter:<server-name>`.

`mcpServerNamespace` is present together with `mcpServers` and requires Claude Code v2.1.335 or later. A plugin with no servers has neither field.